Anthropic's "Real world prompting" course, part of the anthropics/courses repository on GitHub, has a stated audience: experienced developers who have "already dipped their toes into the world of prompt engineering". Within that group, it is aimed particularly at people who have completed the "Prompt engineering interactive tutorial", another Anthropic course in the same repository, which is a step-by-step guide to key prompting techniques.